A solar installer's quoting agent calls one pricing API, installs a few libraries and talks to a scheduling tool server. Its developer wants everything else closed and needs the exact configuration.

For a Claude Managed Agents environment, the deny-by-default policy is `limited`:

```json
{
  "networking": {
    "type": "limited",
    "allow_package_managers": true,
    "allow_mcp_servers": true,
    "allowed_hosts": ["api.example.com"]
  }
}
```

Here `allow_package_managers` permits registries like PyPI and npm, `allow_mcp_servers` permits the agent's configured MCP server endpoints, and `allowed_hosts` admits the pricing API's exact host.

Any of the three opt-in fields may be left out. An omitted boolean flag stays `false`, so dropping one has consequences: `packages` without `allow_package_managers: true` fails with a 400, and so does creating a session whose declared MCP servers are covered by neither the flag nor `allowed_hosts`.